**A letter to a colleague about our Claude tutoring sessions**

You asked how to shorten the long algebra sessions on the Claude Messages API without confusing students. Here is how I would reason about it.

Start with who triggers the summary. Threshold compaction is automatic: once the conversation hits a token threshold, the API summarizes older context inside the request. Our lessons have natural breaks, so I prefer on-demand compaction, where Claude writes a summary only when our application asks, and the summary replaces the earlier messages.

Two variants suit us. Background compaction runs the request while the lesson carries on with its full history, then swaps the summary in on arrival. Keep-tail compaction summarizes the older turns and leaves the last few verbatim after the summary, which protects the problem a student is halfway through.

Think about reasoning too. Preserved thinking means Claude uses thinking blocks from earlier turns only when the current model can read them and nothing ahead of them has changed, whether system prompt, tools or earlier messages. A summary alters what comes first, yet on models with preserved thinking, blocks in turns kept after on-demand compaction can remain valid under stated conditions. Confirm those conditions before relying on it.

Summaries are not the only option. Context editing clears selected history, such as stale tool results or old thinking blocks. We can also admit less to begin with: the tool search tool loads only the tool definitions Claude needs, and dynamic filtering has Claude write and run code that filters web search results or fetched pages before they reach the context window.